**Q: A colleague told me Panther's Claude integration cuts alert fatigue by up to 70% and speeds up triage by up to 60%. Did they get those numbers right?**

Yes, both figures match Anthropic's case study on Panther, the cloud security monitoring platform. According to the case study, Panther's automated triage, powered by Claude in Amazon Bedrock, reduces alert fatigue by up to 70%. It also reports up to 60% faster alert triage and response times. The qualifier matters: the headline statistics appear as "70% reduction" and "60% faster," but the body of the case study states both with "up to," which makes them upper limits. The 70% figure concerns alert fatigue, and the 60% figure concerns speed.